**Q: If I don't mention prices or reviews, I assume the Instant Website plugin by WeInc fills in some plausible placeholder ones so the page looks complete. Is that how it works?**

According to WeInc, it doesn't work that way. WeInc's listing for Instant Website in the Claude marketplace says the page shows only what you told Claude, and that nothing is made up to fill gaps: "no invented reviews, prices, phone numbers or opening hours." If you want your prices, phone number or hours on the page, you need to tell Claude what they are. You can also add details later by asking Claude to change the site.